If a shell command that Claude ran in Chat or Cowork wrote a file under `/tmp`, the user will not find it in any folder on their computer. In Claude Desktop on Claude for Government, the only device locations those commands can write to are the folders the user attached and the working folder of the task. Any other path exists only inside the environment where the commands execute, the sandbox virtual machine.